**You're approved**, shown with **Set up organizations** on the Enterprise Frontier Safeguards (EFS, beta) application page, means the EFS terms aren't open to your company. Where Legacy zero data retention (Legacy ZDR) applies, you can still get the data retention exemption, which allows supported Covered Models (models that require data retention) under Legacy ZDR, in Finish setup. For EFS itself, click **Contact support**. The similar-looking **Approved** with **Finish setup** simply tells you to go on to Finish setup.